**On-call reference card: error messages from Claude in Microsoft Foundry**

Match the message in the failed response to a row, then run the checks listed. A deployment is an instance of a Claude model created in a Foundry resource, and requests address it by its deployment name. RBAC stands for Azure role-based access control.

| Message | What to do |
| --- | --- |
| `401 Unauthorized` or `Invalid API key` (API key authentication) | Verify the key against the one on the deployment's **Details** tab in the Foundry portal, under **Build** > **Models**. |
| `403 Forbidden` | The Azure account might be missing permissions. Confirm that it has a suitable RBAC role, for example **Cognitive Services User** or **Foundry User**. |
| `429 Too Many Requests` | The rate limit has been exceeded. Make the application retry with exponential backoff, and consider asking for a higher limit through Azure support or the Azure portal. |
| `Model not found` or `Deployment not found` | Confirm that the model is deployed, that `model` is the deployment name, and that the model or deployment is available in your Azure region. |
| `Invalid model parameter` | Put the deployment name in `model`, then confirm in the Foundry portal that the deployment exists and is configured correctly. |

Two notes apply to the last two rows. A deployment's name defaults to the model ID, such as `claude-opus-5-6` for Claude Opus 5.6, but a deployment can be given a custom name, and the request must then use that name. C# and Go code spells the field `Model` rather than `model`.

If the checks do not resolve the failure, send support both the `request-id` and `apim-request-id` response header values.